**Can I add the Claude Desktop auto-restart keys to our managed config now and upgrade the devices later? I assume older versions ignore keys they don't know.**

Don't count on that. In a third-party (3P) deployment, add `installedUpdateEnforcementEnabled` and `installedUpdateEnforcementHours`, the keys that make Claude Desktop restart itself onto a version you installed, only after your devices have a version that supports them.

An earlier version can react in two ways. It can show people a configuration warning at every launch. It can also reject the managed configuration that holds the keys and ignore the device's own configuration too. Upgrade the devices first, then add the keys in the same place as `disableAutoUpdates`.